**The Files API surface in the Anthropic Rust SDK**

File operations for the Claude API are grouped in Rust under one accessor, `client.files()`. Calling it requires no beta header. It exposes five methods, which fall into three roles.

*Sending a file in.* `upload` takes an `anthropic::Upload`, a value describing the file, and returns an object whose `id` field identifies the file. Later messages cite that ID, for instance through `DocumentBlockParam::from_file_id(&file.id)` for a PDF.

```rust
let file = client.files().upload(upload).await?;
```

*Getting a file out.* `download` serves the opposite direction, for files that Claude created. It takes a file ID, and its result offers `save_to` for writing to disk:

```rust
client.files().download(file_id).await?.save_to(path).await?;
```

The write replaces anything already stored at `path`. For that reason the developer's code should supply a path of its own choosing, and should not reuse the name attached to the file.

*Managing files.* The remaining methods are `list`, `retrieve_metadata` and `delete`.

Asking Claude a question is absent from this set. A prompt about an uploaded file travels through the Messages API, `client.messages().create(params)`, with the file ID inside a content block. An application that works with files therefore uses both accessors: `client.files()` to move and manage the files, and `client.messages()` to talk to the model about them.